Each new turn of a conversation adds messages, so the useful place to end a cached prefix keeps shifting later. The Claude Messages API can track that position itself: it applies the cache breakpoint to the last cacheable block and moves it forward with every longer request. A single `cache_control` field at the top level of the request, as in this Python call, enables the behavior, which is called automatic caching.

```python
client = anthropic.Anthropic()

response = client.messages.create(
    model="claude-opus-5-6",
    max_tokens=1024,
    cache_control={"type": "ephemeral"},
    messages=[
        {"role": "user", "content": "I'm planning a trip to Lisbon."},
        {"role": "assistant", "content": "Great choice! How many days will you stay?"},
        {"role": "user", "content": "Four days. What should I see first?"},
    ],
)
```